"Which template do I even pick?" A computer science student building a video study-group app for her capstone is staring at Visual Studio's new-project list. Her interface is in C#, Zoom's Windows library is native C++, and she needs a project that sits between them.

That in-between project is a C++/CLI wrapper, which WinForms and WPF apps require in order to use the Zoom Video SDK. The UI Integration Guide for Zoom Video SDK Windows, in the Zoom plugin of Anthropic's knowledge-work-plugins repository, gives two ways to create it. The first is to go to Visual Studio → New Project and choose "CLR Class Library (.NET Framework)". The second is to add `/clr`, the Common Language Runtime Support setting, to an existing C++ project. Since she is starting with no C++ project, the class library template is her route.